Timing, FX, mapping and duplicate posting are four ways a general ledger (GL) and subledger can disagree. Settle-date (T+2) versus trade-date posting makes a timing break that "will clear on 2026-05-07." WM/R 4pm versus Bloomberg close makes an FX break of 12 bps on the base amount. Security ABC123 mapped to account 11420 but fed as 11410 is a mapping break, raised to reference-data. Trade ids 88412 and 88419 duplicating each other means suppressing 88419. These are the illustrative root-cause statements in break-trace, a skill of Anthropic's GL Reconciler plugin in `anthropics/financial-services`.